# Reviewer's questions about a geometry estimate

These questions cover what to check on a geometry estimate, the record that the claude-for-manufacturing plugin's `rfq-to-quote` skill hands to `quote-build`.

**Which inquiry and line does it belong to?** `inquiry_ref` holds the intake form's `rfq_reference`; where the customer gave no reference, it holds the inquiry's own. `line_no` identifies the intake form line, and each line gets one estimate. Both are required, along with `contract_version`, `site`, `geometry_path` and `drawing_revision_priced_to`.

**Is a missing part number an error?** Not necessarily. A new part with no number yet has `part_number` / `part_number_verbatim` set to null.

**Which drawing revision was read?** `drawing_revision_priced_to` gives the revision behind every feature. A null is legitimate only when there is no drawing. That means path A (text specifications), where the estimate then supports only a ROM, a rough-order-of-magnitude figure, or path C1 (a 3D file), where each feature's `source_ref` names the STEP file.

**Was an existing model touched?** On path B, which adapts a different prior part's model, `base_model_ref` records that model and the version at which it was opened. The base model is never overwritten: after the run the producer reads its version again and stops if the version moved. On all other paths the field is null, including a path B line that fell back to C2.

**Can any of it be sent to the customer?** No. The estimate is an internal estimating aid. The plant generated the model in order to estimate from it, so it is not the customer's design and not a proposal. `cost_down_proposals` stays internal too, because a cheaper way to make the part is an idea for the estimator and not a change on offer to the customer.